**List projects: projects that arrive with earlier timestamps**

`GET /v1/compliance/apps/projects`, the List projects endpoint of the Compliance API, can gain entries whose timestamps lie in the past: a project may join the list with earlier timestamps. A request limited to a recent time window can therefore leave such a project out. To list those projects too, send the request without the time filters (`created_at` and `updated_at`).